An electrician notices a pattern. An AI model explains Ohm's law well, yet she doesn't trust what it says about her county's permit rules, the slang her crew uses, or a code revision from this spring.

Her instinct matches what Claude Academy's AI Capabilities and Limitations course calls the limitation zone: topics that are rare, post-cutoff, niche, local or contested. "Post-cutoff" means after the knowledge cutoff, the date at which the model's training knowledge is frozen. The course's examples of niche, local or recent material include industry-specific jargon, regional regulations and something that changed in the last year, and her three worries line up with those.

For these questions she should bring the knowledge herself rather than assume the model has it. She can attach the permit document, define the crew's terms in her prompt, or enable web search for the spring revision.